**Leaving out an organization that lacks project tag access**

Grouping or filtering by project with a parent organization's key fails with `400` if the Usage and Cost Analytics API request reads any organization that doesn't have access to project tags. To get past the error, name only the other organizations, while still following the rest of the rules for parent organizations. The parameter for naming them is `organization_ids` (curl: `organization_ids[]`; Java: `organizationIds`; PHP: `organizationIDs`; C#: `OrganizationIds`; Go: `OrganizationIDs`). Reports by project are in beta, with the header `analytics-usage-cost-2026-08-24`.